**Q: How do I pull fax history from Zoom Phone? Sometimes I want the whole account and sometimes just one extension.**

The Zoom Phone API has a separate endpoint for each case. GET `/phone/fax/logs` returns an account's fax logs, and GET `/phone/extension/{extensionId}/fax/logs` returns the fax logs of the extension whose ID is in the path.

Both operation IDs contain an apostrophe in the Phone reference of the partner-built Zoom plugin for Claude (anthropics/knowledge-work-plugins): the account-level one is `GetAccount'sFaxLogs` and the extension-level one is `Getuser'sfaxlogs`. The second ID says "user", but the operation's summary is "Get extension's fax logs" and its path parameter is `extensionId`.